**In the Anthropic TypeScript SDK I'm passing the workspace ID first to `workspaces.serviceAccounts.remove`, the same way I do for `list`. That's the pattern for all of these, right?**

No. On `client.organization.workspaces.serviceAccounts`, the three methods that act on a single service account (`retrieve`, `update` and `remove`) expect the service account ID in first position, not the workspace ID.

```ts
await client.organization.workspaces.serviceAccounts.retrieve(serviceAccountID, { ...params });
await client.organization.workspaces.serviceAccounts.update(serviceAccountID, { ...params });
await client.organization.workspaces.serviceAccounts.remove(serviceAccountID, { ...params });
```

All three address /v1/organizations/workspaces/{workspace_id}/service_accounts/{service_account_id}. `retrieve` uses GET and `update` uses POST, and each of them returns a `ServiceAccountWorkspaceMember`. `remove` uses DELETE and returns a `ServiceAccountRemoveResponse`.